Real test suites can hang and can start processes of their own, unlike the 10-second sleep that stands in for `run_tests` in Anthropic's Python async tool loop tutorial for the Claude Messages API. A developer who swaps in real background work should confirm that the cleanup function, `end_running_calls()`, can still halt it, child processes included. The developer should also guarantee that each call comes to an end, which is done by giving the slow work a time limit.